**Q: I've been reading through the assistant-ui Managed Agents quickstart and noticed the reducer never fetches anything or reads the time. Is that deliberate?**

It is deliberate. One of the conventions of the assistant-ui × Claude Managed Agents quickstart (anthropics/claude-quickstarts, `managed-agents/assistant-ui`) is to keep `lib/managed-agents/reducer.ts` pure, meaning no fetch, no React and no clocks. The reducer is the module that folds a session's event log into the messages assistant-ui renders.

The project gives two reasons for the rule. Purity keeps the reducer testable, and it keeps replay identical to live, so a session rebuilt from its past events comes out the same as one rendered while the events streamed in.